**Claude Fable 5 and Claude Mythos 5: the full list of readable sources**

Claude Fable 5 and Claude Mythos 5 use thinking blocks, the reasoning sent back from earlier turns, only from:

* each other
* Claude Mythos Preview
* Claude Opus 5
* Claude Opus 4.8, Sonnet 5, Haiku 4.5, and earlier Opus, Sonnet, and Haiku models

No other model keeps the reasoning when a conversation switches away from Claude Mythos Preview. Blocks outside this list are dropped for the request without causing an error.